`thinking` blocks can appear at the start of a Claude Haiku 5.5 response, one or several of them, even if the Claude API request says nothing about thinking. The reason is that adaptive thinking, in which the model determines when and how much to think, is on by default. Client code therefore can't treat the first content block as the answer. It has to select content blocks by their `type` field.